**I'm writing my first error parser for the Claude API. What can I count on being in the body, and can I hardcode the list of error types?**

Errors always come back as JSON. The top-level `error` object always has a `type` and a `message`, and the response also includes a `request_id` field for tracking and debugging:

```json
{
  "type": "error",
  "error": {
    "type": "not_found_error",
    "message": "The requested resource could not be found."
  },
  "request_id": "req_011CSHoEeqs5C35K2UUqR7Fy"
}
```

Don't treat today's types as a closed list. The Claude API versioning policy allows the values within these objects to expand and new `type` values to appear, so give your parser a default branch for types it hasn't seen.